Four is the ceiling on categories when a bucket holder reports confirmed misuse in answer to a Safety Case, the file that Enterprise Frontier Safeguards (EFS) on Amazon Bedrock delivers for flagged Claude transcripts. Only categories that appear in the Case and that the reviewer confirmed get copied over. If not one of them describes the misuse, `other` is used. In `review-responses/CASE_ID.json`, the categories go in `policy_categories`, next to a `determination` of `violation`:

```json
"determination": "violation",
"policy_categories": ["other"]
```